Walt maintains batch scripts for a small print shop and lives in the Windows Command Prompt. A colleague says Claude Code was set up on the office PC, but `claude` comes back as not recognized. Walt wants to learn whether the program was ever put on the machine.

In Windows CMD, `dir` can look at the exact spot where Claude Code's native installer places the program:

```batch
dir "%USERPROFILE%\.local\bin\claude.exe"
```

A listing for `claude.exe` tells him the program is there, and the next thing to check is PATH, the directories CMD searches for commands. `File Not Found` or `The system cannot find the path specified.` means there is no native install. Walt then installs Claude Code, unless it was installed another way, such as with npm or WinGet, in which case he checks for conflicting installations.